**`stop_sequences` ignores thinking content**

`stop_sequences` lists strings that end a Claude API response when they are matched. With thinking on, the matching covers only output outside thinking. If the list contains `END` and Claude writes `END` in the middle of its reasoning, the response carries on. A developer can therefore choose stop strings without worrying about which words Claude uses while it thinks.